Cleaning the template for future chats is not enough once an access token turns up in a tool description sent to Claude. Conversations opened earlier would go on transmitting it with each request. The harness must take the token out of `tools` (or `system`, if it sits there) in those conversations too and delete every thinking block they contain. The same handling applies to injected text and to personal data that must be deleted. The cost is the loss of preserved thinking, the Claude API's reuse of earlier reasoning, in those conversations.